**Which role sends a shell failure back in the conversation?**

After a command from Claude's bash tool (`bash_20250124`, Claude API) overruns its deadline, the application has to add the failure to the `messages` list of the next request. The entry must point at the original call, state what went wrong, and flag the call as failed. All three jobs are done by a `tool_result` block, and the message wrapping it takes `"role": "user"`. In Python:

```python
messages.append({
    "role": "user",
    "content": [{
        "type": "tool_result",
        "tool_use_id": "toolu_01A09q90qw90lq917835lq9",
        "content": "Error: command did not finish within 30 seconds",
        "is_error": True,
    }],
})
```